A spreadsheet-analysis product lets users flip between Claude models in a dropdown during a session. QA tests both directions, sees every request succeed, and marks the two switches as equivalent.

Status codes hide the difference. As of 2026-09-03, a model switch on the Claude API returns 200 whichever way it goes. Direction determines whether the earlier reasoning, held in replayed `thinking` blocks, is actually used. Moving up from Claude Opus 5 or Claude Fable 5 to Claude Fable 5.1 keeps the blocks: they are fed to the model, counted in input tokens, and `input_transformations` is `[]`. Moving down from Claude Fable 5.1 to either older model leaves Fable 5.1's blocks out of that call, and the dropped tokens are not billed. QA should test each direction for whether reasoning was retained, since a successful response comes back in both.